# Auditing the projected-cost column in a Claude model × effort search

In an eval-driven search for a cheaper Claude configuration, many cells (a model tier at an effort level) are never run because their projected cost exceeds c*, the cost of the incumbent passing cell. Go through the projection sheet row by row with these questions.

**What was multiplied?** A valid row is billing texture: the tier's token prices times a measured token profile. A row built from priors alone is invalid.

**At what effort was the profile measured?** It must match the candidate's effort. A low-effort candidate takes the profile banked from a low-effort cell.

**Could the row read too high?** Borrowing the incumbent's profile from a different effort overstates the candidate by roughly the effort ratio. In one measured case, a projection based on a higher-effort incumbent came out 2.8× too high, and redoing it effort-matched showed the candidate was cheaper than the incumbent.

**Could it read too low?** Early projections in one measured program ran about 2× optimistic. Optimistic numbers under-prune, leaving cells in play that should have been set aside.

**What happens to corrected rows?** Pruned cells were deferred, never deleted. Re-admit any that recalibrated projections bring back.

**Is the extension tier's row effort-matched too?** The extension is the tier above the grid. Its low-effort cell is probed before stopping when the top row's low cell has failed and that row's passing cells price near the extension tier. Nothing else recovers a tier that the initial cost-plausibility screen excluded by mistake, so this row needs the same effort matching as the others.